**Q: Chaining verification skills in Claude Code must have a downside. More tokens, I assume?**

Correct: chained verification loops, in which one skill calls another at its end, can increase token spend. Delba de Oliveira's July 22, 2026 article on Claude Code verification loops therefore says it is best to test these loops before deploying them broadly. She names a second cost as well, which is that chaining trades flexibility for automation. When the steps are independent enough that you sometimes want to run one without the others, you can skip chaining. If you sometimes want `/simplify` to clean up a diff with no `/verify` run afterward, for example, leaving the two unchained preserves that choice.